A two-person game studio split its review rules into a second file last week, yet automated reviews still ignore everything in it. Tomás, who set it up, has never protected the default branch.

That explains the symptom. In Claude Code's Code Review, the root `REVIEW.md` holds review instructions and can include another file through a line like this:

```markdown
@review-api.md
```

Code Review replaces that line with the file's contents only when it reads `REVIEW.md` from a protected branch. On an unprotected default branch, the `@` line stays in `REVIEW.md` as plain text. If the pull request changes the file that the line names, the line is left out.

Tomás needs to protect the default branch. A classic branch protection rule counts there. So does a ruleset with **Restrict updates**, or with **Require a pull request before merging** and at least one required approval.